**Waiting for a halted cleanup to pick up again**

A small agency owner asks Claude to file and flag a morning's worth of mail, then switches folders by habit. The activity stops. She reopens the panel and waits ten minutes for it to carry on, but nothing happens.

Waiting will not help. When Claude for Outlook, the add-in that brings Claude into Outlook, is stopped, it does not continue by itself. Her most recent chat usually comes back when the Claude pane opens again, but its last part may be missing, so the chat may not show everything that happened.

She should first check what Claude already did, such as moving or flagging emails. Then she sends the request again. Switching folders is one of the actions that can stop Claude even with a pinned pane, so she stays in the folder this time.